# Questions and answers: running sessions in the claude-quickstarts poller demos

These answers concern the poller demos in `managed-agents/self-hosted-sandboxes/` of anthropics/claude-quickstarts, where a host process claims Managed Agents sessions and runs each one in a sandbox.

**Why does the container exit after the agent is done?**
That is the normal ending. The message `session idle after end_turn ...; stopping` is logged 60 seconds after the agent finishes, and then the container exits.

**Can one poller handle several sessions at once?**
No. The `ant` CLI stops a work item when the launch script `on-work.sh` returns, so the script remains attached to its container. Start more `start.sh` processes for concurrency.

**How do I know `docker-memory/` really kept its memories?**
Wait for the first container to exit, create a second session asking what it remembers, and look for the recall in `ant beta:sessions:events list --session-id ...`. To inspect the store on the server, use:

```
ant beta:memory-stores:memories list --memory-store-id "$store" --view full
```

**The `openshell/` agent reports errors. Is something broken?**
Three failures are intended and show that the policy held: `Permission denied` for `/etc/hi.txt`, `curl: (7) Failed to connect` for `example.com`, and a 403 carrying `"error":"policy_denied"` for `/v1/models`. Writes to `/workspace` and `/tmp` should succeed. The two network denials appear in OpenShell's logs:

```
openshell logs "$sandbox" --source sandbox -n 500 | grep -E 'ALLOWED|DENIED' | grep -v SSH:
```

**What does `archil/` need before sessions can run?**
It polls like the Docker demos, with `on-work.py` in place of `on-work.sh`, but puts each session in an Archil persistent sandbox with a shared EDGAR disk. It calls for extra Archil credentials, `pip install -r requirements.txt` and a one-time `python seed.py` load, and `./fanout.sh` wraps session creation.